Fatima runs a product-description generator for an online craft shop. It worked for months on Claude Haiku 4.5, but after she changed the model name to the newer small model, requests started coming back rejected with a 400 error. Her code sets a few sampling options and also writes the opening words of the model's reply for it.

Anthropic warns that code written for Claude Haiku 4.5 can break on Claude Haiku 5.5. These request features can return a 400 error:

- manual extended thinking (`budget_tokens`)
- `temperature`
- `top_p`
- `top_k`
- assistant message prefill, meaning text supplied as the start of the assistant's reply

Fatima searches her request code for each item. She finds `temperature`, `top_p` and a prefilled assistant message, removes all three, and sends the request to `claude-haiku-5-5` again.